# How to install Anthropic's financial services plugins in Claude

Installing Anthropic's financial services plugins takes two stages: adding the Financial Services marketplace, which makes the plugins available, and then adding the plugins you want from it.

**Stage 1: add the marketplace**

1. Open Claude.
2. Go to Customize > Plugins > Add > Add marketplace.
3. Select Browse Anthropic sources.
4. Select Add next to Financial Services, then select Done.

These steps do not apply on a Team or Enterprise plan, where Browse Anthropic sources is not shown. On those plans an admin adds Financial Services for the whole organization from Organization settings > Plugins & skills.

**Stage 2: add the plugins**

1. Find the financial services plugins on the Plugins page.
2. Select the financial analysis plugin and then Add. It is the core plugin, so it comes before the rest: the shared tools and the shared MCP data connectors that every other financial services plugin uses come from it. On its own it builds comparable company analyses, DCF (discounted cash flow) models, LBO (leveraged buyout) models, and 3-statement financials.
3. Add whichever other plugins your work calls for, such as equity research or private equity, the same way.
4. When a plugin has connectors, connect them when Claude asks.

**After installation**

No separate switch needs to be turned on, because added plugins activate automatically. Each plugin brings Skills, its packaged capabilities for specific tasks, and these are applied when they are relevant to the work. To call one yourself during a session, type "/" or click the "+" button.